**Glossary: Workload Identity Federation terms for AWS callers of the Claude API**

**Workload Identity Federation (WIF).** The mechanism through which an AWS workload reaches the Claude API by exchanging an OIDC identity token signed by AWS. Two paths exist. The recommended one calls the AWS STS `GetWebIdentityToken` API. The other, the Kubernetes projected-token path, is an alternative for EKS workloads only.

**Anthropic-side resources.** Three objects make up the Anthropic half of the setup: a federation issuer, a service account, and a federation rule. Creating them requires permission to do so in the Claude Console for the Anthropic organization. Their values are identical whether typed into the Console wizard or submitted to the Admin API.

**Federation issuer.** The registration of the token's signer. For STS tokens, `issuer_url` holds an address that belongs to one AWS account alone:

```json
{
  "name": "aws-sts",
  "issuer_url": "https://<uuid>.tokens.sts.global.api.aws",
  "jwks": { "type": "discovery" }
}
```

**Discovery mode.** The `jwks` setting shown above. It suits AWS STS because the account's issuer URL exposes a public JWKS endpoint.

**Federation rule.** The resource that matches incoming tokens and maps them to a service account.

**`subject_prefix`.** A field in the rule's `match` object, compared with the token's `sub` claim. That claim contains the calling role's ARN in the form `arn:aws:iam::<account>:role/<role-name>`.

**`audience`.** The companion field in `match`. It names the audience that the workload passes to `GetWebIdentityToken`, as in this example:

```json
"match": {
  "subject_prefix": "arn:aws:iam::123456789012:role/inference-worker",
  "audience": "https://api.anthropic.com"
}
```

**`https://sts.amazonaws.com/` claim.** An additional claim in the STS token that carries `aws_account`, `org_id`, `principal_id`, and any `request_tags` supplied by the caller.

**`condition`.** A Common Expression Language (CEL) expression on a federation rule. It can match on the values in that additional claim when role ARN and audience do not give fine enough control.